Tomasz, a platform engineer, is writing a Claude Code handler that reacts to shell commands and also to tools from a connected MCP server. He has started typing out interfaces for each tool's arguments by hand.

Claude Code generates those types for a mod, a plugin whose hooks run on events (v2.1.287 or later). They appear in the mod's `.claude-plugin/types/` directory when Claude Code loads the mod from `--plugin-dir` in an interactive session, or loads a mod that Claude wrote.

Two files cover tools. `claude-code-tools/index.d.ts` declares the inputs and results of the built-in tools, so checking `e.tool === 'Bash'` narrows `e`, the event argument that a hook receives. `claude-code-mcp/index.d.ts` declares the inputs of the session's MCP tools. That second file is updated when the mod hot-reloads with a server connected, so Tomasz connects his server and then saves a code change to trigger the reload.